A design office manager lets an older part's model be used as the starting point for estimating a new one. He asks what shows which version was opened and what happens if the file changes during the run.

The geometry estimate in the claude-for-manufacturing plugin has an optional field for this, `base_model_ref`. It records the prior part's model and the version it was opened at. It applies to path B only, the geometry path on which a different prior part's model is adapted to a new drawing and saved as a new document.

The base model is never overwritten. The producer of the estimate reads the model's version again after the run and stops if it moved.

On every other path `base_model_ref` is null. That includes a path B line that fell back to C2, the path that builds from the drawing, because the prior model was unavailable.